An inventory assistant for a warehouse has a view-only switch that managers flip during stock counts. The developer implements it entirely by appending this message to the conversation, on a Claude API model that accepts system messages:

```json
{
  "role": "system",
  "content": "Read-only mode is on. Do not change stock levels."
}
```

Claude treats a `role: "system"` message as coming from the operator, and appending one is the right way to announce the change without disturbing earlier thinking on models with preserved thinking. It does not guarantee that Claude follows the instruction, however.

A limit such as read-only mode belongs in the code that runs the tools. The warehouse application should check the switch itself before executing any tool call that writes to stock levels, and decline to run that call while the switch is on. The system message informs Claude, and the tool-running code enforces the limit.